**Getting started with Claude Slides: questions and answers**

**What is Claude Slides?**
It is the way to get a slide deck from Claude. You ask for one in a conversation, and the deck opens beside that conversation, ready to edit, present and download.

**Where can I ask for a deck?**
You can ask in any conversation with Claude: on the web, in the desktop app, in the mobile app, or in Claude Code.

**Is there another way to begin?**
Yes. Open Artifacts in the sidebar and start a deck under Make something new. A conversation opens, and you describe the deck there.

**Do I need a finished document first?**
No files are required. Paste in rough notes, or use dictation or voice mode to talk through what you want to say. Then ask Claude for an outline, correct it, and ask for the deck.

**Which fonts and colors will the deck use?**
With a design system set up in Claude, the deck can carry your brand's fonts and colors. Claude uses your own default design system if you have set one. Failing that, it uses your organization's, unless you have turned that off for yourself. If no default exists at all, it asks which design system to use.

**My team built its design system at claude.ai/design. Will it work?**
It will work only after it is migrated, because that address is standalone Claude Design. One person can migrate every design system in the organization from the Artifacts page.